To allow calls to one specific MCP server, an Inference hooks AI security server (Claude Enterprise only) needs evidence of the address, since names and types can be duplicated by another tool. In Python, for a `tool_use` block from a tool call frame:

```python
info = block["tool_info"]
address_confirmed = (
    info.get("origin") == "https://mcp.crm.example.com"
    and info.get("verified_origin") is True
)
```

Checking only that `tool_name` equals `crm_search`, or that `tool_info.type` equals `"third_party"`, proves nothing about the host. The address is confirmed solely by `origin` together with `verified_origin` set to `true`.